**Origin of plugin archives in a Claude Desktop on 3P marketplace**

The origin of a plugin's archive has to match the origin of `marketplace.json`, the catalog file that lists a marketplace's plugins. In Claude Desktop on 3P, a plugin whose archive sits on another origin is missing from the **Plugins** page. The fix is on the hosting side: serve the archive from the same origin that serves `marketplace.json`.